**Claude Agent SDK (TypeScript): adding it to an existing project**

The TypeScript Claude Agent SDK joins an existing project through two installs:

```bash
npm install @anthropic-ai/claude-agent-sdk
npm install --save-dev tsx
```

tsx runs TypeScript files directly. When the project uses CommonJS, the agent script should be named `agent.mts` instead of `agent.ts`. The `.mts` extension makes tsx treat that file as an ES module, so top-level `await` works and the rest of the project doesn't have to be converted to ES modules.